**Starting a prompt evaluation workflow for Claude**

A custom prompt evaluation workflow tests how well a prompt works when it is sent to Claude. Building one begins with two steps: stating a clear goal for the prompt, and producing test data for it.

The Claude Academy course "Claude with Amazon Bedrock" teaches this with a prompt that writes AWS-specific code. A user describes a task, and the prompt should return one of three output types:

- Python code
- a JSON configuration
- a regular expression

The key requirement concerns what else the response may hold, and the answer is nothing. It should contain only the requested code, with no header above it, no footer below it and no explanation.

With the goal fixed, the course writes a deliberately simple first version, because a small starting point keeps the work manageable. "Prompt v1" is a Python f-string template with one placeholder for the user's task:

```python
prompt = f"Please provide a solution to the following task: {task}"
```

This version does not mention AWS, the three output types or the code-only requirement. It is a starting point whose performance the evaluation will measure.

Test data is the second step. The course has Claude generate the test cases, which gives a repeatable process for creating datasets matched to a specific use case, here short AWS coding tasks. Creating the dataset comes before the later stages of the workflow, which are running the evaluations and measuring how the prompt performs.